**Running shell commands without prompts, apart from a few**

To let Claude Code run all Bash commands unprompted while keeping a handful blocked, combine two pieces of configuration. One piece rejects the few commands you don't want: a PreToolUse hook that you register, which can block a call by exiting with code 2. Blocking hooks take precedence over allow rules, so the other piece can be broad: the entry `"Bash"` added to your allow list.